**Four lines, annotated: the Security posture rule for rapid attestation changes**

Among Anthropic's sample rules for a security information and event management (SIEM) system, one flags a person who changes more attestations in a short time than is usual for the organization.

```
type == "org_security_control_attestation_updated"
AND actor.type == "user_actor"
| group by organization_uuid, actor.user_id over a sliding 1 hour of created_at
| where count(distinct id) >= 10
```

The syntax belongs to no particular query language. Its names are fields of the Compliance API Activity Feed. Across the samples, the only other names are `stored_at`, a label for when you stored an activity, and lists or aliases of your own.

**Line 1** selects the activity type that all five sample attestation rules read. This rule draws on `actor.type`, `actor.user_id`, `organization_uuid`, `id` and `created_at`; others in the set also use `status` and `action`.

**Line 2** keeps only activities whose actor is a `user_actor`.

**Line 3** forms one group per organization and person. The window slides along `created_at`, so the count reflects how fast the person worked, whatever pace your ingestion ran at. One hour is an example.

**Line 4** sets the threshold. Ten is an example too, and both numbers should come from your own activity. Deduplicate by `id` before this or any rule counts activities.

**What the query does not show** is the alert condition. Count over every activity you have stored, but alert only for a group holding an activity stored since the rule's last run. Suppose nine changes were stored yesterday and a tenth, created within the same hour as those nine, arrives today. The late one joins the group, the count reaches 10, and today's run alerts.